The basic agent identity setup for self-hosted Claude Managed Agents leaves the token signing key on disk as `signing-key.pem`, named in the `key_file` setting. Two alternatives avoid a file. If the key should come from your secret manager, the setting is `key_secret`. If you prefer AWS KMS or Google Cloud KMS, the setting is `kms_key`.